`egressGateway.ownAPIPortPolicy: true` in `cma-server-values.yaml` keeps your own limit on API port 8400 when the egress gateway is on in self-hosted Claude Managed Agents on Kubernetes.

```yaml
egressGateway:
  ownAPIPortPolicy: true
```

Your network policies must then allow these sources on 8400: your clients or load balancer, sandboxes and the dispatcher in the `cma` namespace, and pods labeled `anthropic.com/role: environment` in `cma-server`. Allow any Prometheus scraper on port 9464 in your policies as well, instead of setting `server.telemetry.prometheus.scraper.namespace`.